An investment club's app receives quarterly company reports from its members, and the developer has been copying the words out of each file with a script. The revenue charts and balance tables get lost along the way, and those are what members ask about most.

PDF support on the Claude API fits this job, because Claude can be asked about any text, pictures, charts and tables in a PDF that the developer provides. The report goes into a Messages API request as a `document` content block, alongside a text block holding the member's question.

Analyzing financial reports and understanding their charts and tables is one typical use. Others include extracting key information from legal documents, helping with document translation, and converting the information in a document into structured formats.